**Is there a Google Cloud flavor of the `ant` sandbox worker that I should be downloading? I can't find one.**

You won't be running a prebuilt one. With Claude Managed Agents (beta) on Claude Models on Google Cloud (Anthropic managed), the environment worker for a self-hosted sandbox is code that you write. The worker is the process on your infrastructure that claims queued sessions and executes the agent's tool calls, and your version does this by calling the Environments Work endpoints directly.

Don't uninstall your tooling, though. Your own machine, as opposed to the worker host, still needs either the `ant` CLI or the SDK, because that is where you read the queue stats and create sessions.